Conference organizers draft their event schedules with a Python assistant on Claude Opus 5.6. The plan itself merits full attention, while a one-line recap for a status email does not. Per-message effort, a Claude API beta, handles the switch in the Python SDK:

```python
client = anthropic.Anthropic()

response = client.beta.messages.create(
    model="claude-opus-5-6",
    max_tokens=4096,
    output_config={"effort": "high"},
    messages=[
        {"role": "user", "content": "Plan a one-day conference in three short steps."},
        {"role": "assistant", "content": "1. Book the venue. 2. Confirm speakers. 3. Open registration."},
        {"role": "system", "content": [], "output_config": {"effort": "low"}},
        {"role": "user", "content": "Summarize the plan in one sentence."},
    ],
    betas=["mid-conversation-output-config-2026-07-01"],
)
```

The top-level effort remains `high`, which lets the cached prefix keep matching. The empty system message drops the level to `low` beginning with the next user turn, the routine summary request. The call goes through `client.beta.messages.create`, with the beta named in `betas`.